Hassan runs operations for a chain of garden centres. His old inventory program is configured to talk to the live stock database, and he worries that an automated check of the rewritten version might run the old code against real data, or quietly tweak a test until things go green.

The `modernize-verify` command in Claude Code's code-modernization plugin sets limits on both. Before running any test suite or the legacy code, Claude is told to read its configuration for the databases and services it connects to. If any of them is not a local or throwaway instance, Claude stops and asks which environment to use. The command also tells Claude to write nothing in `legacy/`, and never to hand-edit the built code, the tests, an output or a result to improve a verdict. Anything a person owns, Claude never ticks or approves.